**Q: Schema validation passed on my claude-for-legal branch, so I'm done with local checks and can open the PR, right?**

Not yet. The CLAUDE.md of anthropics/claude-for-legal lists two more checks to run after `claude plugin validate`. The first is a tool-scope lint for the managed-agent cookbooks, which makes sure that an orchestrator (a cookbook's `agent.yaml`) does not over-grant tools. The second is a sanity check, a Python one-liner that opens every file matching `**/*.json` and parses it with `json.load`.

```bash
python3 scripts/lint-tool-scope.py

python3 -c "import json,glob; [json.load(open(f)) for f in glob.glob('**/*.json', recursive=True)]"
```

Run both of them together with the schema validation before opening the pull request.